A logistics company is porting its Python cost exporter to a Go service, while a sister team writes a version in Java. Both copy the snake_case field names used to attach names to claude.ai projects, and neither finds those fields in its SDK.

The task is unchanged: match the project ID in a Usage and Cost Analytics API row (grouping by project is in beta, for Claude Enterprise organizations with access to project tags) to an entry from Get Chat Project Usage or Get Project Usage, then read the name. The Anthropic SDKs spell the three fields by language:

| Field | Java | PHP | C# and Go |
| --- | --- | --- | --- |
| `claude_project_id` | `claudeProjectId` | `claudeProjectID` | `ClaudeProjectID` |
| `project_id` | `projectId` | `projectID` | `ProjectID` |
| `project_name` | `projectName` | `projectName` | `ProjectName` |

Java ends the ID fields in `Id`, whereas PHP, C# and Go use `ID`. The Go service therefore compares `ClaudeProjectID` with `ProjectID`.